# Operations note: Claude Code self-hosted runners on version 2.1.347

This note records what Claude Code 2.1.347 (December 14, 2026) changed for teams that operate self-hosted runners.

**Secrets.** Rotation stopped requiring a restart. The orchestrator picks up a new secret from the file given in `--environment-secret-file`, so a rotation procedure can leave out the restart step.

**Health and memory.** `GET /healthz` gained two fields, `connected` and `last_error`, which show why a runner isn't polling. On Linux, low memory began producing a log warning, and `/metrics` gained two gauges for it.

**Nested sessions.** For sessions that combine `--nested-model-access` with server-managed settings, 2.1.347 made a breaking change: an older Claude Code started inside one was refused until you updated it or turned the option off. Version 2.1.348 (December 15, 2026) then returned `--nested-model-access` to how it worked in 2.1.346, with no nested model access under server-managed settings or Anthropic-managed git.

**A safeguard that runners lack.** The release added a check on macOS, Linux and WSL that refuses an `rm` of the home folder, the whole disk or a top-level system folder, including from a script. Self-hosted runners are excluded, as are setups with a temporary config folder.

**Telemetry.** OpenTelemetry exports over HTTP gained retries for an unreachable collector, and endpoints gained support for IPv6 addresses and `user:password@`. On `claude_code.llm_request` spans, `gen_ai.request.model` lost the `[1m]` tag, and `gen_ai.response.id` became the message ID, absent on failed requests.